At most 8 helper sub-agents run at once, or 16 at full size, under the concurrency line of the starting request:

```
Data access allowed: files only
Concurrency: at most 8 helpers at once, 16 at full size
```

Those lines sit with the run folder, size and files under RUN SETTINGS. The request goes on to give the trial's NCT id, then the question (goal, what counts as success, the decision informed, the audience), then optional confidential background. Sending it in a Claude Science session with Delegation on starts Anthropic's Clinical Trial Forecast skill.